An electrician worries that his monthly report will be finished before he has seen what is still unresolved. The month-end-prep skill in Anthropic's Small Business plugin stops for him at Step 6, the owner sign-off gate, where it tells Claude to present this summary:

```
Needs attention (uncategorized or unreconciled):  X of X resolved
Settlement discrepancies:                        X flagged, X resolved
Suspicious duplicates:                           X flagged, X cleared
Missing receipts:                                X outstanding
Payroll cross-check:                             matched / X difference / no payroll connector
```

Claude then asks: "Ready to write the P&L summary and export the close packet?"

The skill's instruction is firm: "Do not proceed to Steps 7–8 without explicit confirmation." Those steps are the profit and loss narrative and the close packet export. Until the electrician clearly says yes, neither is to be produced.